If `mcpdo connect` in MCP Inspector v2 cannot bring up its background connection daemon, the reason is written to disk in the daemon directory. Startup failures go there as part of the daemon's stderr, and so does the secret-store warning. The file to open is `mcpdod.log`, at `~/.mcp-inspector/mcpdod.log` when the default directory is in use. Read it before triggering another start, because the next launch of `mcpdod` recreates the file.